For a monthly report, Hannah downloads every dream her team has ever created and then discards the ones outside the month in a script. The Claude API can narrow the window for her.

The beta List Dreams endpoint, `GET /v1/dreams`, takes two optional query parameters for creation time. `created_at[gt]` keeps only dreams created after the given moment, and `created_at[lt]` keeps only those created before it. Each takes an RFC 3339 date-time string.

```bash
curl -G https://api.anthropic.com/v1/dreams \
    --data-urlencode 'created_at[gt]=2026-11-01T00:00:00Z' \
    --data-urlencode 'created_at[lt]=2026-12-01T00:00:00Z' \
    -H 'anthropic-version: 2026-10-21' \
    -H 'anthropic-beta: dreaming-2026-04-21' \
    -H "Authorization: Bearer $ANTHROPIC_API_KEY"
```

Both bounds are exclusive, so a dream created at exactly either timestamp is not returned.